`@anthropic-ai/bedrock-sdk` and `@anthropic-ai/sdk` are two Anthropic npm packages for TypeScript and JavaScript, and they differ in the route they take to Claude. The first, the Anthropic SDK for AWS Bedrock, reaches the Claude API through AWS Bedrock. The second, the main Anthropic TypeScript SDK, is meant for the direct Claude API, which is served at api.anthropic.com.